The start (host) flow of the Zoom plugin's macOS Join/Start Pattern ends with a rule about host-only controls: they are enabled only after privilege verification. This is the third step for a Zoom Meeting SDK app on macOS. It follows the backend's delivery of the host `ZAK` token and role-aware signature, and the execution of the start flow with the host token. The Zoom plugin is a Claude plugin in Anthropic's knowledge-work-plugins repository.